**Comparing the two Zoom Phone migration maps: endpoints and webhook events**

The phone skill of the Zoom plugin, a partner-built Claude plugin in the anthropics/knowledge-work-plugins GitHub repository, lists two migration maps for Zoom Phone. A migration map pairs an older name with the name that succeeds it. One map covers API endpoints, which an integration calls, and the other covers webhook events, which an integration receives. The same vocabulary (call log, call history, call element) runs through both, but the entries have different shapes.

**API map: one step per entry.** Each endpoint is paired with a single successor.

| Older endpoint | Successor |
|---|---|
| `GET /phone/call_logs` | `GET /phone/call_history` |
| `GET /phone/call_logs/{callLogId}` | `GET /phone/call_history/{call_history_uuid}` |
| `GET /phone/call_history_detail/{callHistoryId}` | `GET /phone/call_element/{call_element_id}` |

The first two rows move from call logs to call history, and the second row also swaps the parameter `callLogId` for `call_history_uuid`. The third row starts from a different place. Its older endpoint is already named for call history detail, and its successor is named for a call element, with `call_element_id` in place of `callHistoryId`.

**Webhook map: two steps per entry.** Every event in this map has three names in sequence, because the noun inside the event name changes from `call_log` to `call_history` and then to `call_element`. The deletion event shows the pattern:

```
phone.call_log_deleted -> phone.call_history_deleted -> phone.call_element_deleted
```

**The practical difference.** A developer looking up an endpoint in the plugin's map finds one destination, and no single endpoint entry passes through all three nouns. A developer looking up a webhook event finds a chain, with an intermediate `call_history` name and a final `call_element` name.